The Code execution and file creation toggle in Claude for iOS and Claude for Android turns file creation on or off for users on the Free, Pro, Max and Ultra plans. To reach it, the user opens the side menu, taps the gear (or their initials or photo) to open Settings, and selects "Capabilities", where the toggle appears.